**Windows Message Loop guide: two symptoms routed to one document**

The Windows Message Loop troubleshooting guide (`troubleshooting/windows-message-loop.md`) is where the zoom-meeting-sdk-windows skill, part of the partner-built Zoom plugin, sends two complaints: "Authentication times out" and "Callbacks never fire". The skill notes that when an app using the Zoom Meeting SDK for Windows lacks a Windows message loop, the fault manifests as an "authentication timeout" even with a valid JWT, the token used to authenticate with the SDK.